**Q: I have RNA-seq FASTQ files on my workstation, and a colleague sent me a GEO accession to reanalyze. Is there a Claude skill that handles both?**

Yes. The `nextflow-development` skill, part of the Bio-Research plugin in Anthropic's knowledge-work-plugins GitHub repository, runs nf-core bioinformatics pipelines on sequencing data. It covers three pipelines, `rnaseq`, `sarek` and `atacseq`, for RNA-seq, WGS/WES (whole-genome or whole-exome sequencing) and ATAC-seq data. The input can be local FASTQ files or public datasets from GEO/SRA.

Its description lists the topics that trigger it: nf-core, Nextflow, FASTQ analysis, variant calling, gene expression, differential expression, GEO reanalysis, GSE/GSM/SRR accessions and samplesheet creation. A request that names an accession such as GSE110004 falls on that list.